**Names, IDs and ARNs of a Bedrock memory store compared**

The `anthropic_beta_bedrock_memory_store` resource in the Anthropic Terraform provider (public beta) manages a container for agent memories on Amazon Bedrock. It carries several strings that look like identifiers, and they differ in who sets them, what they point to and whether they stay the same.

| Attribute | Kind | What it refers to | Notes |
|---|---|---|---|
| `name` | Required argument | The store | It need not be unique. |
| `id` | Read-only | The store | It is unique and has the form `memstore_...`. |
| `resource_arn` | Read-only | The store itself | It never changes and can be null. |
| `created_by.iam_user_actor.arn` | Read-only | An IAM user | It is the ARN at the time of the request. |
| `created_by.iam_user_actor.iam_user_id` | Read-only | An IAM user | It is the user's unique ID. |

The `name` is what you write in the configuration: 1 to 255 characters, with no control characters. The agent sees it in sessions that attach the store. Since several stores may share a name, the name doesn't single one out. The `id` does, and it is the value used to attach the store to a session.

`resource_arn` is easy to mistake for a role reference, but it is the ARN of the memory store and not of an IAM role. A store that was created without one reports null.

The two IAM user fields describe the creator rather than the store. Renaming an IAM user changes that user's ARN and leaves its ID alone, so after a rename the recorded `arn` can differ from the user's current ARN while `iam_user_id` still matches.